A knitting-pattern helper on Claude Sonnet 5.6 runs each response through a cleanup step that discards blocks with blank text before adding them to history. It looks harmless, yet later requests fail. Some of the discarded items are thinking blocks whose text is empty, and skipping them is a known cause of prefix check failures. The prefix check applies to requests that return thinking blocks to a model with preserved thinking, and it fails when earlier content changed or a thinking block between others was left out.

The cleanup step should not touch what gets resent: every assistant turn goes back exactly as the Claude API returned it, empty-text thinking blocks included. If the helper also restores saved projects, that path deserves a separate look, because rebuilding a saved conversation is another cause of failures and has its own fix.